For teams that want a conversation to end in a deck they can show a client, Gamma's Claude Marketplace listing points to a native connection with Claude. The listing claims that teams can make that move, from talking something through to a client-ready deck, in one motion. The product with this native Claude connection is Gamma, an AI content creation platform.